**Just checking: when Zoom App instances talk through `postMessage()`, the payload is a JSON string that I serialize and parse myself?**

That's correct. According to the zoom-apps-sdk skill in the Zoom plugin from Anthropic's knowledge-work-plugins repository, messages between a Zoom App's main client and meeting instances are JSON strings. The sending instance applies `JSON.stringify` to build the `payload`, and the receiving instance runs `JSON.parse` on `event.payload` inside its `onMessage` listener:

```javascript
await zoomSdk.postMessage({
  payload: JSON.stringify({ type: 'greeting', data: 'Hello from this instance!' })
});

zoomSdk.addEventListener('onMessage', (event) => {
  const message = JSON.parse(event.payload);
  console.log('Received:', message.type, message.data);
});
```